Marguerite runs release engineering at a logistics firm on a Claude Enterprise plan. Last week an admin disabled a model for the whole organization in the claude.ai admin console. Her developers lost it right away, yet an automated Claude Code job that authenticates with an organization service key still runs on that model. She suspects a bug.

This is how organization model restrictions are scoped in Claude Code (v2.1.187 or later). They take hold in two cases: when a member signs in, and when a member uses their own API key. Both identify a person. Organization-scoped credentials, of which organization service keys are one example, are not tied to any user, so the restriction does not apply to them.

When Marguerite audits where the disabled model can still be used, she should count member sign-ins and members' own keys as covered and jobs using organization service keys as outside the restriction.